**Porting an agent's instructions, tools and model**

Three settings carry over when an `Agent(...)` from the OpenAI Agents SDK moves to the Claude Agent SDK in Python. Text formerly given as `instructions` goes in `system_prompt`. The `tools=[fn]` list is expressed through both `mcp_servers` and `allowed_tools`, and `model` keeps its name. All of them are set on `ClaudeAgentOptions`. Here `policy_server` is an in-process MCP server made by `create_sdk_mcp_server` that holds a tool named `check_policy`:

```python
from claude_agent_sdk import ClaudeAgentOptions

expense_options = ClaudeAgentOptions(
    model="claude-sonnet-5-5",
    system_prompt="You approve or flag expense submissions.",
    mcp_servers={"expense": policy_server},
    allowed_tools=["mcp__expense__check_policy"],
)
```